Marcus manages brand materials and has put logos, fonts and templates into subfolders alongside his instructions for Claude. He asks what the bundled result will be called and whether his subfolders will survive intact.

The skill-creator guide in the plugin-dev plugin (`anthropics/claude-plugins-official`) answers both questions. Its `package_skill.py` script first validates the skill, which is a folder holding SKILL.md and optional `scripts/`, `references/` and `assets/` directories. If validation passes, the script creates a zip file named after the skill, for example `my-skill.zip`. That archive includes all of the skill's files and maintains the proper directory structure for distribution, so Marcus's `assets/` files stay where SKILL.md expects them. He runs:

```bash
scripts/package_skill.py <path/to/skill-folder>
```

The zip is produced only when the validation step succeeds.